**Q: Our release pipeline on Claude Platform on AWS edits Managed Agents environments and retires old ones. Does retiring count as an update, since both are POSTs?**

No, archiving has its own AWS IAM action. Each top-level environment route maps to a different action in the `aws-external-anthropic` namespace:

| Route | Action |
| --- | --- |
| `POST /v1/environments` | `CreateEnvironment` |
| `GET /v1/environments` | `ListEnvironments` |
| `GET /v1/environments/{id}` | `GetEnvironment` |
| `POST /v1/environments/{id}` | `UpdateEnvironment` |
| `POST /v1/environments/{id}/archive` | `ArchiveEnvironment` |
| `DELETE /v1/environments/{id}` | `DeleteEnvironment` |

Your pipeline needs `UpdateEnvironment` for edits, plus `ArchiveEnvironment` or `DeleteEnvironment` depending on whether retiring means archiving or deleting. When you look for these calls in CloudTrail, expect Data events, which is the type for every environment route.